A logistics company runs a nightly job that snapshots each organization's configuration through Claude's Compliance API. Every call to the settings endpoint now fails with a 403 `permission_error`:

```text
Missing required scopes. Got: ['read:compliance_org_settings'] Needed one of: ['read:compliance_org_data', 'read:org_audit']
```

A scope is a permission attached to a key, and `Got:` lists the ones this key carries. The only one here, `read:compliance_org_settings`, is retired and does not authorize any request. A Compliance Access Key (`sk-ant-api01-...`) that carries nothing else gets this error on every call to `GET /v1/compliance/organizations/{organization_id}/settings`, so retrying will not help.

The developer also cannot find the old scope when creating a key, because a retired scope cannot be selected or granted. The replacement Compliance Access Key should be created with `read:compliance_org_data` selected.